**Long-running session, lots of short-lived helper agents. Is archiving threads required in Claude Managed Agents, and what does it buy me?**

Archiving is optional, and what it buys you is room. A session in Claude Managed Agents (beta) can have at most 25 child threads at a time, and idle threads count until you archive them. Archiving a thread that has completed its work frees its place. With the Python SDK:

```python
archived = client.beta.sessions.threads.archive(thread.id, session_id=session.id)
print(archived.status, archived.archived_at)
```

Here `thread` is one of the session's threads, and the result's `status` and `archived_at` let you check the outcome. The call succeeds only if the thread is `idle`. The primary thread, advisor consultation threads and a workflow run's threads don't count toward the 25, and the server archives a run's threads itself.